A developer reading review findings needs to know what is wrong, where it is, why it matters and what to change. The README of Anthropic's `pr-review-toolkit` plugin says its agents report in that shape: clear issue identification, specific file and line references, an explanation of why something is a problem, and suggestions for improvement, all ordered by severity. It describes this output as "structured, actionable" and claims it for all six agents in PR Review Toolkit, which lives in the `claude-plugins-official` repository.